**Q: I remember that one failed token refresh on a Claude Code self-hosted runner meant 401s on every turn until the next scheduled refresh. Still true?**

No, that was the behavior before v2.1.274: the runner stopped retrying a failed fetch after a few attempts, and a failed turn didn't trigger a fetch.

From v2.1.274, when a turn ends with a 401 or 403 from the Anthropic API, the runner fetches a fresh `CLAUDE_CODE_OAUTH_TOKEN`, the session's short-lived token, and passes it to the session. The failed turn itself isn't retried. If the fetch fails, the runner logs an `inference_token refresh failed` line saying when it will retry, and it keeps retrying for as long as the session runs. Self-hosted environments are in public beta on Team and Enterprise plans.